**I've done ops for years and might volunteer. What classic infrastructure work does MCP's Infrastructure WG cover: DNS, CI, monitoring?**

All three, across three areas of the Model Context Protocol (MCP) Infrastructure Working Group's scope. Hosting and publishing takes in websites, documentation hosting, CI/CD, deployment, package publishing access, domains, DNS and certificates. Supporting resources means compute, storage, credentials and any other infrastructure that MCP needs today or adopts later. Maintenance covers monitoring, upgrades, recovery, ownership changes and removing resources that are no longer used. Certificates for a project domain, a deployment pipeline, or cleanup of unused storage would each fit within one of these areas.